**What exactly gets counted toward Claude's 20-image threshold? Only what the user attached just now?**

Everything in the request counts, which is more than the newest message. On the Claude API, going past 20 images switches on a stricter per-image dimension limit, and the tally includes all `image` blocks: those from earlier turns that you resend as history, and those nested in `tool_result` content, such as screenshots handed back to the computer use tool. An agent loop or a lengthy chat can therefore pass 20 while adding one picture at a time.

Two approaches are safe on all platforms. Resize so that neither side of any image is above 3,000 px, or hold each request to 20 or fewer image and document blocks combined.